**Bringing an element into view with the Claude browser toolset**

When a particular element needs to be scrolled into view, the Claude Messages API browser toolset offers an action that identifies the element by reference rather than by coordinate. That reference is passed as `target`, of type `BrowserRefTarget`, and a `tab_id` can optionally be added to choose the tab. The action's name is `scroll_to`, and it takes this input:

```
BrowserScrollToInput
  target: BrowserRefTarget
  tab_id: optional string or null
```